**Authenticating with AWS keys instead of an Anthropic API key**

Moving a curl request for a workspace's rate limits from `api.anthropic.com` to Claude Platform on AWS changes how it authenticates. The header `Authorization: Bearer $ANTHROPIC_API_KEY` is dropped. The AWS access key ID and secret access key are passed, joined by a colon, as `--user "$AWS_ACCESS_KEY_ID:$AWS_SECRET_ACCESS_KEY"`, and curl signs the request for the region and the service `aws-external-anthropic`:

```bash
--aws-sigv4 "aws:amz:$AWS_REGION:aws-external-anthropic"
```

This signing method is AWS SigV4, and it is how the beta List Workspace Rate Limits endpoint of the Claude API is called on AWS.